# How to move an existing MCP extension into its stage directory

These steps are for Extension Maintainers of an `ext-` repository that existed when SEP-3392 (Extension Lifecycle, created 2026-09-25) reached Final. That Model Context Protocol process SEP shows an extension's stage by the directory holding its specification.

1. **Find the assigned stage.** `ext-apps` and `ext-auth` use `specification/stable/`. `ext-skills`, `ext-tasks` and `ext-server-card` use `specification/beta/`.
2. **Do not write a new SEP.** The extension's existing SEP counts for the assigned stage. For `ext-server-card`, that is SEP-2127.
3. **Move the specification, and keep the repository name.** The extension's identifier and wire behavior also stay as they are.
4. **Relocate snapshots and drafts.** Where dated snapshots or a `draft/` directory sit directly under `specification/`, which was the layout in `ext-apps` and `ext-tasks`, put them under the extension's own directory:

   ```text
   specification/beta/tasks/2026-07-28/
   ```

5. **Get a Core Maintainer's approval.** Extension Maintainers perform the move, and a Core Maintainer approves it. Renaming a repository takes administrator access, but moving a directory takes only write access, so the approval supplies a check that permissions do not. An extension enters `specification/beta/` or `specification/stable/` only through a pull request approved this way, which stops it from showing a stage that no SEP granted.
6. **For a Beta extension, record the intended destination.** The existing SEPs do not say whether the extension is heading for Core or for Stable. Add that to the extensions page, which lists each extension alongside its stage. The destination is not binding.

Expect links to the old paths on the default branch to break after the move.